The Claude Enterprise Skill content scan inspects custom Skills in claude.ai and Claude Cowork for signs of malicious behavior. Those signs include instructions that tamper with Claude's safeguards, hidden code execution, and transfer of your data to an outside service. An organization that has the feature available should enable it and keep completing the manual review checklist, because the scan adds to that review and doesn't take its place.